Hiro leads a data science group of three people inside a much larger organization. He cares only about whether his own analysts have asked for a higher spending cap, yet his script downloads everyone's requests and discards most of them in a loop.

The Claude API can narrow the list on the server. On `GET /v1/organizations/spend_limit_increase_requests`, the List Spend Limit Increase Requests endpoint, the optional query parameter `actor_ids[]` filters by requester. It is an array of strings, and each string is a tagged user ID of the form `user_...`, such as `user_01WxYzAbCdEfGhJkMnPqRsTu`. Hiro supplies the IDs of his three analysts in `actor_ids[]` and gets back the requests those people made, most recent first. The filter works on these IDs, not on names or email addresses. An analyst who is no longer a member has no requests in the results.